**Four mistaken assumptions about upgrading to Claude Sonnet 5**

**"Our prompts will need a rewrite."** Usually they will not. Claude Sonnet 5 performs well out of the box on prompts written for Claude Sonnet 4.6, and it has particular strengths in coding and agentic tasks. The tuning work tends to go into specific behaviors, among them response length, effort level and adaptive thinking.

**"Deprecated features still run."** Manual extended thinking, in which the request sets a thinking budget itself, was deprecated on Claude Sonnet 4.6 and no longer exists on Claude Sonnet 5. The Claude API answers this setting with a 400 error:

```text
thinking: {type: "enabled", budget_tokens: N}
```

Adaptive thinking with the effort parameter takes its place.

**"`high` means the same thing on both models."** The effort parameter trades intelligence against token spend, but its labels do not line up across versions. As a rough mapping, Claude Sonnet 5 at `high` is comparable to Claude Sonnet 4.6 at `max`. A benchmark that pairs `high` with `high` therefore compares unlike settings. Pair them by observed thinking length instead.

**"Shallow reasoning calls for a cleverer prompt."** Check the effort level first. Claude Sonnet 5 respects effort strictly, especially at the low end. At `low` and `medium` it limits its work to what was asked and does not go beyond the request, which helps latency and cost. When reasoning on a complex problem looks thin, raising effort to `high` or `xhigh` is the recommended response, ahead of prompting around the weakness.